**From a user question to console output in a C# tool app**

Three steps take a C# program from a question to Claude's printed answer when tools are involved: describe the request and tools, wait for the loop to end, and write out the text blocks. In Anthropic's C# SDK these map to the beta `client.Beta.Messages.ToolRunner`, then `RunUntilDoneAsync()`, then `TryPickText`. Here `client` is an `AnthropicClient`, and both tools already exist.

```csharp
var runner = client.Beta.Messages.ToolRunner(
    new MessageCreateParams
    {
        Model = Model.ClaudeOpus5_6,
        MaxTokens = 1024,
        Messages =
        [
            new BetaUserMessageParam { Content = "What's the weather like in Paris?" },
        ],
    },
    [getWeatherTool, calculateSumTool]
);

var finalMessage = await runner.RunUntilDoneAsync();
foreach (var block in finalMessage.Content)
{
    if (block.TryPickText(out var textBlock))
        Console.WriteLine(textBlock.Text);
}
```